Sofia administers accounts at a university research institute, where each person's Microsoft directory record holds more than one field that looks like an email address. While linking Claude to those logins, she has to decide which field Microsoft should pass along when someone signs in.

The setting is the email claim, the value Microsoft Entra ID sends to Claude as the user's address during single sign-on (SSO). In the Claude application's **Single sign-on → SAML** page, under **Attributes & Claims**, the email claim should send `user.mail`, or the same attribute that will be used for SCIM provisioning.

Her institute is on an Enterprise plan and will use SCIM, which is limited to Enterprise plans and eligible Console organizations. She sets the claim to `user.mail` and notes it for the SCIM mapping, since mismatches are the most common cause of login failures.